**I enabled `pause_after_compaction` and got `refusal` with an empty summary. What happened, and where's the reason?** *Java, Claude Messages API.*

Safeguards blocked the compaction summary. Under threshold compaction (the beta `compact_20260112` edit, header `compact-2026-01-12`), the API pauses in this case just as it would after a successful summary, but two things differ: the `compaction` block is empty (`Optional.empty()` for its content in Java), and the stop reason is `refusal` in place of `compaction`.

For the reason, read `stop_details`, which is `stopDetails` in Java and PHP and `StopDetails` in C# and Go. It gives the policy category if there is one, so handle its absence. Because nothing was summarized, retain your original messages when continuing.